Creating a skill in Claude, a reusable package of instructions for a type of task, is mainly an act of description. The author names three things: the format the task needs, the tone that fits their voice, and an example of what a good result looks like. The finished skill hands all three to Claude in one move. For a weekly team update, the format might be three sections (wins, blockers and priorities) with at most three bullets each, and the tone might be direct and factual.